**How to add and verify an AWS KMS key in the Claude Console**

These steps register a customer-managed encryption key (CMEK) on Claude Platform. They assume that the key already exists in AWS KMS and that you have its ARN, the identifier that AWS gives the key.

1. Open the Data retention page in the Claude Console and go to **Encryption keys**. The direct address is `https://platform.claude.com/data-controls/retention#encryption-keys`. When that area is missing from the page, choose **Organization** in the dropdown menu at the top.
2. Click **Add key** under **Encryption keys**.
3. Type a **Display name**, pick **AWS KMS**, and click **Continue**.
4. Read the value labeled **Organization ID for the key policy** in the dialog box. Open your key policy, the document in AWS that controls who may use the key, and make sure that it contains this same ID.
5. Paste the ARN into the **KMS key ARN** field and click **Add**.
6. Find the key in the **Encryption keys** list and click **Verify** beside it.

Verification has two outcomes. **Connected** means that the check passed. **Connection failed** means that it didn't, and the CMEK troubleshooting guidance is the place to look for the cause.

A verified key is ready for the remaining task on Claude Platform, which is attaching it to a workspace from the same Data retention page.